**Which requests a guarded webhook channel refuses**

Web pages on the same machine can reach a local port, so a Claude Code webhook channel can turn away requests whose `Host` isn't `localhost` or `127.0.0.1`, along with any that carry an `Origin` header. A channel is a research preview MCP server that pushes events into a session. A test that passes both checks targets `localhost` on the server's port and adds no `Origin`:

```bash
curl -X POST localhost:8788 -d "build failed on main: https://ci.example.com/run/1234"
```

On a server written with this guard, a request that breaks either rule gets a 403 and `curl` prints `forbidden`.